**Which scope for reading compliance activities, and where does the key go?**

The scope is `read:compliance_activities`. Two key types can call the Compliance API Activity Feed (the organization-wide activity log): a Compliance Access Key carrying that scope, recognizable by the prefix `sk-ant-api01-`, or an Admin API key, which starts with `sk-ant-admin01-`. The scope requirement applies to whichever one you pick.

Put the key in the `x-api-key` header and send `anthropic-version: 2026-10-21` with it:

```bash
curl --fail-with-body -sS \
  "https://api.anthropic.com/v1/compliance/activities?limit=5" \
  -H "x-api-key: $ANTHROPIC_COMPLIANCE_ACCESS_KEY" \
  -H "anthropic-version: 2026-10-21"
```

Claude Platform on AWS and Claude Models on Google Cloud (Anthropic managed) authenticate differently, using the platform's base URL and credentials instead of a key.